How does a developer govern how deeply Claude Opus 5.5, Claude Opus 5.6 or Claude Sonnet 5.6 thinks? Neither turning thinking off with `thinking: {type: "disabled"}` nor capping it with `budget_tokens` works, since the Claude API returns a 400 reading `"thinking.type.disabled" is not supported for this model`. The request should leave `thinking` out and rely on the effort level, which is `medium` when nothing is set. That control is `output_config.effort`.